**Q: I'm fairly new to Zoom's API and I'm building a tool to manage emergency service locations in Zoom Phone. Am I right that listing the locations and reading one location's details need two different read scopes?**

Yes. The Zoom plugin's granular scopes reference in anthropics/knowledge-work-plugins assigns `phone:read:list_emergency_locations` to "List emergency service locations" and `phone:read:emergency_location` to "Get emergency service location details". The single-location write operations each have their own scope as well: `phone:write:emergency_location` to add a location, `phone:update:emergency_location` to update one and `phone:delete:emergency_location` to delete one. All five come with an `:admin` or a `:master` suffix, so a full string looks like `phone:read:list_emergency_locations:master`. The scope names say `emergency_location`, without the word "service" that most of the endpoint titles use.